Reviewing code for a drone survey service, an engineer sees that the SDK rejects agent notifications more than about five minutes old. He worries that a delivery retried after an outage will be refused as stale, and he proposes replacing the check with home-made verification.

The replacement is unnecessary. For Claude Managed Agents webhooks, Anthropic re-stamps the `webhook-timestamp` header on every attempt, so retries pass the five-minute freshness check in `client.beta.webhooks.unwrap()`. Verification should stay with that SDK method and not be hand-rolled.

The re-stamping has a consequence for the service's flight log. The header records the time of the delivery attempt, not the time when the session changed state. The moment of the event itself is the payload's top-level `created_at`, a value such as `"2026-03-18T14:05:22Z"`, and that is what belongs in the log.